**Q: I heard Claude Enterprise billing is usage-based now. We still have Standard and Premium seats. Has something already changed on our account that I missed?**

Nothing has changed on your plan. On a seat-based Claude Enterprise plan, the older kind built on Standard and Premium seats, three things stay as they are until your organization migrates to the current usage-based billing model: the seat types, the usage limits, and the usage credit options. What you heard describes the current Enterprise offering, which charges a seat fee for access and bills usage separately at API rates. There is a time limit to plan around, though. The seat-based billing model cannot continue past your organization's next contract renewal.